# Lab exercise: predict where five values end up

This exercise uses the Anthropic Terraform provider (beta). For each value, decide whether it appears in state, Terraform's stored record, and whether it appears in plan output.

The rule to apply: configured values are stored in state as plain text, and plans print those same values, including when a plan ends up in a CI log or a pull-request comment.

## The configuration

A skill declares these two `file` blocks inside `anthropic_skill`:

```hcl
file {
  path   = "my-skill/SKILL.md"
  source = "files/SKILL.md"
}

file {
  path    = "my-skill/notes.md"
  content = "Use metric units."
}
```

The same configuration has an agent whose system prompt is marked as sensitive, a deployment with a GitHub repository token, and an OpenTelemetry destination.

## Answers

1. **`my-skill/SKILL.md`.** It is given as `source`, so state retains only a hash of the file.
2. **`my-skill/notes.md`.** It is written as `content`, so "Use metric units." is stored word for word and shows in plans.
3. **The system prompt.** The sensitive marking hides it from plan output, yet Terraform writes it to state anyway. Custom tool schemas and memory content are stored in state too.
4. **The GitHub repository token.** It appears in neither place, because it is a write-only argument, sent to the API and not stored. Vault credential secrets get the same treatment.
5. **The OpenTelemetry destination.** State holds its endpoint URL and header names. For an encryption key, the counterpart is the key's identifier. State for organization resources such as these contains no secrets.